Before a self-hosted Claude Managed Agents server can trade signed JWTs for per-agent OAuth tokens, check four things: all servers are on the latest release; your issuer and signing key are shared with no other deployment; a fitting authorization server is available (open-source Keycloak works, given extra setup); and an API client targets your own server. These are among the requirements for workload authorization grants (WAG), which are in beta.